The server-side loop of the Claude API handles a turn that calls only server tools, the tools whose code Anthropic runs (`web_search`, `web_fetch`, `code_execution`, `tool_search`). It runs the operation and feeds the output back to the model before the response reaches the application. The exception is a loop that stops before it completes, which most often happens because it pauses.